A 403 error reading "Access restricted by network policy. Contact IT Administrator." can appear when a script calls the Messages API from a cloud sandbox with `limited` networking, using a valid key owned by a Claude organization other than the one running the session. That call is accepted before December 14, 2026. The error comes from the limited-sandbox restrictions in Claude Managed Agents (beta), under which a rejected call returns one of three status codes: 400, 403, or 404.